An operations engineer prefers to type each setup command himself so he can write them into his team's runbook. The OpenShell demo for Claude Managed Agents, in `anthropics/claude-quickstarts`, has a manual path. The one-time setup runs from the demo's directory:

```sh
ant apply .
cp .env.example .env
```

`ant apply .` creates the self-hosted environment and the agent and records their IDs in `claude-lock.json`. Next he mints a key for that environment in the Console (Environments -> the environment -> Keys), uncomments `ANTHROPIC_ENVIRONMENT_KEY=` in `.env`, and sets it. Then he starts the sandbox side and leaves it running:

```sh
./start.sh
```

The script builds the image and then polls the environment, which is a work queue, for sessions to run in NVIDIA OpenShell sandboxes.